To let someone look at the Members page of a Claude Enterprise organization without being able to add, edit, or remove anyone, give their custom role the User Management admin permission at the View level, which shows the page in read-only form. The Manage level of that permission opens the same organization settings page with write access. Either grant takes effect only for people whose role is set to "Custom."